**What counts as a "progress update" on Claude Opus 5.6?**

*I'm building my first tool-using agent on the Claude API and keep meeting this term. Is it a special event type I have to subscribe to?*

It's a name for some of the text the model writes while working. On Claude Opus 5.6, any text between tool calls that runs longer than a sentence or two is a progress update. Such text arrives in a `thinking` block, and those blocks are empty by default, so you won't see it unless you ask. Text between tool calls that's shorter than that still comes in ordinary `text` blocks.

To get summaries of progress updates, set the `display` field of `thinking` to `"summarized"`, or to `"updates"`, which is in beta and needs the `thinking-display-updates-2026-08-18` header.